**Q: Why can my translation agents run `git diff` but not `git checkout` under the Claude Code Migration Kit's settings?**

The split is between mutating and read-only git commands. The Claude Code Migration Kit's `settings.json` denies the mutating ones because many agents can share a single worktree. If one of them runs `git reset` or `git checkout`, it destroys the in-flight work of every other agent in that worktree. The kit's example is sixteen agents sharing a worktree, where one reset wipes out the work of fifteen. Read-only commands, namely `git status`, `git diff` and `git log`, stay allowed because reviewers use their output as evidence.